A team lead has just narrowed the signed network limit for her research agents and asks how soon a sandbox that now exceeds it will be caught. Her team runs Claude Managed Agents on the openshell-policy reference from Anthropic's claude-quickstarts repository, where that limit is called the ceiling.

It will be caught when that session's next work item arrives, and no sooner. The same delay applies to other kinds of policy drift: a rule approved by hand and a changed gateway setting are also noticed only at the next work item.

ARCHITECTURE.md treats this as an open point and sketches a fix. The reviewer loop already lists every sandbox, so it could prove each one whose policy revision changed and stop those found outside the ceiling. The document describes that as a possibility, so she should plan around the current delay.